**Why a survey prompt still appears when Claude Code metrics are off**

A developer may find that Claude Code sends no usage metrics, error reports or `/feedback` reports, yet still shows a session rating prompt and still checks hostnames before WebFetch retrieves a URL. That mix is the default on four providers: Claude Platform on AWS, Microsoft Foundry, Google Cloud's Agent Platform and Amazon Bedrock. The prompt is the session quality survey and the lookup is the WebFetch domain safety check, and neither depends on the provider. A host platform can change the metrics default to on with `CLAUDE_CODE_PROVIDER_MANAGED_BY_HOST`.